**The container is down. Is the job finished?**

Not yet. On self-hosted Claude Managed Agents, shutting down the place where a session's tools run (with your own workers, a container or VM) is only the first of three steps that follow pausing the session's agent. The session's queue entry, called its work item, still has to be force-stopped, and after that the credentials have to be revoked and replaced. A Kubernetes deployment adds one more task, which is stopping a `Terminating` pod of the session. Together these make up stopping a sandbox by hand.